Reviewing a skill that Claude has made starts with asking to see it. A skill is a set of written instructions that Claude opens when a job matches it. In the same chat where it was made, send a request such as "Show me a diagram of the skill where I can see the instructions written as markdown." Then give Claude any feedback that would improve the skill.